**Q: I'm new to this. If I care mostly about stocks and company filings, which tools in the Aiera plugin should I know by name?**

Four tools in the Aiera plugin match those interests. For stocks, which the tool names call equities, there are `find_equities` and `get_equity_summaries`. For filings, there are `find_filings` and `get_filing`. Each pair has one name beginning with `find_` and one beginning with `get_`. Aiera's plugin is listed in the Claude marketplace and gives access to Aiera's financial data APIs, with filings named in its description alongside live events and company publications.